An infrastructure team at a logistics company keeps its Slack assistant configuration in a Git repository and reapplies all of it on every merge. An engineer began writing a cache of already applied operations, afraid that replaying them would pile up duplicates.

For most operations that cache is unnecessary. In the Claude Tag API (in beta, for Claude Enterprise organizations only, managing Claude Tag in Slack), every change except creating a Claude Tag Bundle is safe to repeat. The second request leaves the resource in the state that the first one produced.

Attaching a Bundle shows the pattern. If the pipeline attaches the same Bundle again, the API answers `200` and returns the Bundle target that already exists, whose ID starts with `btgt_`. Only Bundle creation needs a guard, because repeating it produces a second Bundle.